**Two of my Claude API requests were blocked by the same retention setting, yet one came back 400 and the other 404. Is that a bug?**

No, the status code depends on the model. Covered Models are the Claude models that require 30-day data retention unless your organization qualifies to use them with zero data retention. When your configuration falls short of that requirement, the Claude API refuses the request as follows:

| Model | Error |
|---|---|
| Claude Fable 5, 5.1, 5.2 | 400 `invalid_request_error` |
| Claude Opus 5.6 | 400 `invalid_request_error` |
| Claude Mythos 5, 5.1, 5.2 | 404 `not_found_error` |

Treat the 404 with care. It can also mean you don't have access to that Claude Mythos model, so have your account team confirm access before you turn retention on.